**After `user_profile_already_linked`: the customer's choice sets the next step**

`user_profile_already_linked`, when raised because the user profile is tied to another Claude organization, leaves two paths in Claude Platform OAuth linked billing (beta). A customer who wants to stay keeps the existing connection. If an approval is still needed, a person holding the Admin or Billing role in the linked organization approves with the same profile. A customer who wants a different organization goes through the procedure for moving a customer to another organization.